**Two dates for programs that call the Claude API from a cloud session**

A program that sends Messages, Files, or Managed Agents requests, or scheduled task triggers, with another organization's credential can begin failing the week of December 14, 2026. One that calls the Admin, Analytics, or Compliance API with such a credential is affected from January 13, 2027 UTC. Both dates concern Anthropic-hosted Claude Code cloud sessions set to **Limited** or **None** network access, where Claude Console API keys count as another organization's. All of these request types fall under blocked calls.